**Runbook: one agent in a multiagent Claude Managed Agents session is doing the wrong work**

**Background.** Multiagent orchestration in Claude Managed Agents lets the agent of a session hand work to other agents, either as subagents or in workflows, and lets it consult an advisor model. An agent can also write dynamic workflows, which are programs that run many agents in the background and combine their results. Every agent in a multiagent session works in its own session thread.

**Situation.** A session is translating a help center, with the articles divided among subagents. Output for one language looks off topic.

**Procedure.**

1. List the session threads to find the agent responsible for that language.
2. Stream that thread to follow what the agent is doing.
3. Interrupt the thread if the agent is on the wrong task.
4. Archive the thread once you are finished with it.

Those four operations (list, stream, interrupt and archive) are what session threads offer.

**After the incident.** Open the session viewer in the Claude Console to see what the agent did. Check the per-session usage totals to see what it used.

**Tightening control.** If the review shows a tool call that a person should have seen first, such as a custom tool that publishes an article, adjust the permission policies. They cover calls to the agent's built-in, MCP and custom tools, and they set whether each call is allowed, waits for your approval, or is checked by the server.